Two engineers building a webinar-scheduling tool disagree. One says their Zoom sign-in already rejects forged callbacks, so a second safeguard is redundant. The other worries about someone grabbing the authorization code on its way back to the app.

The state-parameter guide in the Zoom plugin's OAuth skill (partner-built, in Anthropic's knowledge-work-plugins repository) recommends using both safeguards together "for maximum security", because they address different threats. The `state` parameter, a random value stored in the session and checked in the callback, protects against CSRF (Cross-Site Request Forgery). PKCE protects against authorization code interception: the app sends a `code_challenge` in the authorization request and supplies the matching `code_verifier` when exchanging the code. Both go into the same authorize URL:

```javascript
authURL.searchParams.set('state', state); // CSRF protection
authURL.searchParams.set('code_challenge', code_challenge); // PKCE
authURL.searchParams.set('code_challenge_method', 'S256');
```